To keep Claude Managed Agents (beta) sandboxes away from your cluster's Kubernetes API endpoint, or another address of yours outside the private ranges that the `cma-sandboxes` chart blocks already, list it in `egress.clusterCIDRs`. In certain cases described by the install guide, `egress.clusterIsPrivate: true` is used instead. The install also fails unless `cma-values.yaml` names the cluster type (`gke`, `eks`, or `generic`) in `platform` and marks the Claude API's address as public.

```yaml
platform: generic
egress:
  clusterCIDRs:
    - 203.0.113.10/32
  cmaServer:
    public: true          # the Claude API has a public address
```